The return value of `FileMetadata.expiresAt()` is an `Optional` in the Claude Java SDK, which matches the fact that an expiry on a Claude Files API upload is optional. When `expiresInSeconds` is left off the upload, the file has no expiry and the `Optional` is empty. Call `client.files()` with no beta header, on SDK 2.56.0 or later, as this example does.

```java
FileMetadata meta = client.files().upload(
    FileUploadParams.builder()
        .file(Paths.get("/path/to/doc.pdf"))
        .build());
System.out.println(meta.expiresAt()); // an empty Optional
```